How a developer-tools company tests frontier models, when it picks Claude Fable 5, and where safeguards and data retention fit in were the topics Anthropic put to Vladislav Tankov of JetBrains. The article describes him once as JetBrains Agent Systems CTO and once as CTO at JetBrains. His answers appeared on claude.com on August 13, 2026, under the title "Securing the frontier: How JetBrains evaluates and deploys Claude Fable 5."